**Is the member's user ID a number?**

*Question:* Quick one: I typed `user_id` as an integer in my model for the Claude API's compliance group member list. Also, is there anything human-readable to identify people by?

*Answer:* Change the type to string. In a response from List Compliance Group Members (`GET /v1/compliance/groups/{group_id}/members`), `user_id` is the member's user identifier in the form of a tagged ID, for example `user_01WxYzAbCdEfGhJkMnPqRsTu`. That value contains letters and an underscore, so it can't be stored as an integer. For something a person can read, use `email`, a string holding the member's email address, such as `jane.doe@example.com`. Both fields appear on each member object inside the response's `data` array, next to the `created_at` and `updated_at` timestamps.